Several designers on Rafael's team code inside Claude Desktop, and their usage isn't appearing in the team's cost figure alongside their colleagues'.

To count Claude Desktop's Code tab in a group's total on a Claude apps gateway, an admin works in this order:

1. Meet the conditions for applying `code` settings in the Code tab.
2. Put a setting, such as `attributionProject` (the key naming the group), under a gateway policy's `code` key.
3. In that same edit, rename every `cli` block to `code` so the gateway can start.

Logging spend by group also requires `billing_group_tag` on the gateway and Claude Code v2.1.327 or later on each replica and on developers' machines.

Rafael shouldn't read the result as complete Desktop usage. Spend from Cowork, Chat, and other Code tab sessions can be missing from the total.